**Do I have to fill in `name` and `description` for every Claude Code skill?**

No, both are optional. In the YAML frontmatter at the top of a skill's `SKILL.md`, `name` sets the command name that the `/` menu shows. Leave it out and Claude Code uses the name of the skill's directory.

`description` is the one field that is recommended. It states what the skill does and when to use it, and Claude reads it to decide when to apply the skill. Without it, Claude Code falls back to the first non-empty line of the markdown content, so that line ends up doing the job.

```yaml
---
name: api-conventions
description: API design patterns for this codebase
---
```